`refreshInterval` is an optional field in Claude Code's `statusLine` settings that re-runs the status line command on a fixed timer, every N seconds with a minimum of `1`, in addition to event-driven updates. Event-driven triggers can go quiet when the main session is idle, for example while a coordinator waits on background subagents. The timer keeps time-based or externally-sourced segments current during those periods.

```json
{
  "statusLine": {
    "type": "command",
    "command": "~/.claude/statusline.sh",
    "refreshInterval": 5
  }
}
```